**Truncated or absent summaries on Claude Opus 5.6**

A summary that ends abruptly or never appears can be the result of a token limit set too low. Claude Opus 5.6 produces lengthy summaries when it uses compaction, which is in beta, and they need room. The floor is 64,000 when effort is `xhigh` or `max`, and 16,000 otherwise, on all Messages API requests where compaction can occur. The setting to raise is `max_tokens`, shown here for `xhigh` effort:

```json
"max_tokens": 64000,
"output_config": { "effort": "xhigh" }
```